`SubscriptionsListenResult`, the result of a `subscriptions/listen` request in Model Context Protocol (MCP) version 2026-07-28, requires two fields. `resultType` is a string inherited from `Result`, and `_meta` is a `SubscriptionsListenResultMetaObject` that overrides the `_meta` of `Result`. Apart from those two fields, the result body is empty.

```ts
interface SubscriptionsListenResult {
  resultType: string;
  _meta: SubscriptionsListenResultMetaObject;
  [key: string]: unknown;
}
```